An office manager at an architecture firm keeps hearing developer friends describe how much they get done with Claude Code. He doesn't write software and wonders whether anything comparable exists for someone in his job. Anthropic's answer is Cowork, which the company says it built "to bring the power of Claude Code to everyone." The division of labor in Cowork is simple to state: the user sets the goal, and Claude delivers finished, professional work. So the office manager's part is to describe the outcome he wants, and Claude's part, by Anthropic's account, is to return the completed result. Anthropic later added plugins to Cowork, which bundle skills, connectors, slash commands, and sub-agents, as a way to go further than setting a goal.